A support lead at a coaching platform forwards complaints that transcriptions "failed" in the browser. The backend engineer cannot tell whether the work failed or whether only the connection was dropped.

For Zoom Scribe fast mode, the synchronous transcription path, the troubleshooting guide "Common Drift and Breaks" in the partner-built Zoom plugin of anthropics/knowledge-work-plugins recommends request-level logging of file name, file size, mime type, upstream elapsed time, and response payload size and top-level keys. These fields show whether the origin completed successfully while the browser or edge timed out.

The guide also gives a signature to look for. If nginx access logs show `499` while the app logs later show this line, the transcription succeeded and only the browser-side request path was lost:

```
zoom_request_finished status: 200
```

The engineer compares both logs for each complaint before telling support what happened.